The limit on new identity tokens in Claude Tag's Federated agent access applies per organization. Its agents can request 1,000 tokens at once, then 200 a minute. The count covers all federated connections together, so gateways, cloud roles, and authorization servers draw on the same allowance. Past the limit, a request that needs a new token can fail with HTTP 503. These numbers are current behavior and may change.